A session or scheduled run can keep going with its old network access after a Claude Enterprise organization changes its HIPAA setup. That is expected behavior for anything that began before the change or just after it: such sessions and runs are not ended, and the network access they had earlier can persist. The change in question is applying the unified HIPAA configuration, which includes Claude Code cloud sessions and cloud scheduled tasks and is meant for organizations that handle protected health information under a BAA with Anthropic.